A physics graduate student named Tomasz has a pile of simulation scripts from former lab members. He wants somewhere other than his own laptop to run them, and a labmate mentions a marketplace plugin for Claude with an odd name. Before going further, Tomasz wants to know what kind of thing it actually gives him.

The plugin is Sprites, and its Claude marketplace listing defines the term directly. A Sprite is "a hardware-isolated execution environment for arbitrary code: a persistent Linux computer." The listing places the isolation at the hardware level and says the environment is meant for arbitrary code, which covers inherited scripts like his. It also describes the machine as running Linux and as persistent. The plugin's MCP server is how Claude creates and manages these sprites.